An infrastructure developer at a construction-software company is connecting a private project-estimates server to claude.ai. He has started a script to issue a TLS certificate by hand, along with a calendar reminder to reissue it.

The Claude Enterprise MCP tunnel stack, the containers that link a private Model Context Protocol (MCP) server to claude.ai, has a component for this job, called `setup`. It generates the server certificate for the proxy (`mcp-proxy`) and also the certificate authority (CA) that signs that certificate. Using a setup token, it adds the CA to the tunnel, which is how Anthropic can verify the proxy's certificate. Renewal happens through scheduled runs of `setup`. An Owner creates the token in claude.ai under **Organization settings > Tunnels**. The component relies on the tunnel certificate API, which is in beta, unless the company uses its own certificates.